If no tool call should proceed until a person signs off, the server-determined `auto` policy of the Claude Managed Agents beta is the wrong fit, since it may let a call run unapproved. The policy that holds each call for approval is `always_ask`. Unchecked execution of an MCP server's tools is appropriate only when you trust the server, and the policy for that case is `always_allow`.